**Q: Do the objects inside an array's `items` need `additionalProperties` too, or can I skip it there? This is for Claude structured outputs.**

They need it. Structured outputs in the Claude API (JSON outputs through `output_config.format` and strict tools with `strict: true`) require `additionalProperties: false` on all objects, and an array item that is an object counts:

```json
{
  "type": "object",
  "properties": {
    "attendees": {
      "type": "array",
      "items": {
        "type": "object",
        "properties": {"name": {"type": "string"}},
        "required": ["name"],
        "additionalProperties": false
      }
    }
  },
  "required": ["attendees"],
  "additionalProperties": false
}
```

`false` is also the only supported value. Setting the keyword to `true`, or to a sub-schema such as `{"type": "string"}`, is not supported.